Removing routes, moving some routes to a different tunnel, and asking your Anthropic account team about the route limit are the options when one MCP tunnel in Claude Enterprise carries more routes than it may. You learn about the problem from the tunnel client's log, where the message includes the text `exceeds limit 100`.